On Claude Platform, the term multimodel strategy describes a cost technique in which two Claude models share one application's workload. One of the two is a frontier model, and the other is a lower-cost model. The work is arranged so that most tokens are billed at the lower-cost model's rate. The frontier model stays part of the system, so the application reduces its spend without dropping frontier capability. The technique commonly takes one of two shapes: an executor that escalates hard decisions to an advisor, or an orchestrator that delegates bulk work to lower-cost workers.